**If nobody can find the drawing callout, I'd guess Claude stops and flags it instead of filling in a plausible tolerance. Right?**

Right, that is what the ncr-writeup skill in Anthropic's Claude for Manufacturing plugin instructs. It tells Claude never to assert or invent a requirement that it cannot locate. The requirement for a nonconformance report (NCR) has to come from a drawing, a spec, a standard clause or a customer PO flow-down, which the skill reads from Microsoft 365 documents, and it can also work from uploaded drawings. When no requirement can be located, Claude flags the NCR as blocking and says what was searched. The skill describes blocking at this point as a normal, correct outcome.